**Calls through the Vapi connector**

The Vapi connector is part of the Vapi plugin in the Claude marketplace, a plugin for building, testing and managing Vapi voice AI agents from Claude. The plugin's listing sets out two conditions for calls placed through the connector. First, such calls need the user's approval. Second, they open by saying that an AI assistant is calling on the user's behalf, so the person who answers is told this at the start.